The `assistant` message that carries the `compaction` block comes first in a Claude API create request that restarts a message thread after threshold compaction (beta). No messages may precede it:

```json
"messages": [
  {
    "role": "assistant",
    "content": [{ "type": "compaction", "content": "[summary text]" }]
  }
]
```

The request also must not finish with an `assistant` message containing anything besides the block. Violating either rule might get the request served but not stored, and the next continue request then returns a 404 error.